**Enabled an hour ago, still nothing in Claude**

An hour after Anthropic switched on sign-up for your connector, you add the connector in Claude and see no offer to sign up. That can be normal, because the change takes about 2 hours to reach users. Wait, then add it again. The earlier question is whether Anthropic has switched it on at all, which is the first thing to confirm whenever the beta **Continue with Claude** dialog box is missing.